**Project tag key endpoints in the Claude Admin API**

List Project Tag Keys, Get Project Tag Key, List Project Tag Values and Add Project Tag Value are the four beta Admin API endpoints that work with tag keys, the names under which projects are tagged, and with their value lists. All are relative to `https://api.anthropic.com/v1/organizations/apps`.

| Endpoint | Request |
| --- | --- |
| List Project Tag Keys | `GET /project_tag_keys` |
| Get Project Tag Key | `GET /project_tag_keys/{project_tag_key_id}` |
| List Project Tag Values | `GET /project_tag_keys/{project_tag_key_id}/values` |
| Add Project Tag Value | `POST /project_tag_keys/{project_tag_key_id}/values` |